Claude Models on Google Cloud (Anthropic managed) matches the Claude API in its support for preserved thinking, the feature that determines whether Claude can use a thinking block returned from an earlier turn. Both platforms list it as available in the Messages API and in Managed Agents. The models are the same nine in each case: Claude Fable 5.2, Claude Mythos 5.2, Claude Fable 5.1, Claude Mythos 5.1, Claude Opus 5.6, Claude Opus 5.5, Claude Sonnet 5.6, Claude Sonnet 5.5, and Claude Haiku 5.5.